**Decision guide: optional keys and changes made outside `.env` in a Zoom Phone integration**

Some parts of a Zoom Phone setup depend on how the app is built, and some are not handled by environment variables at all. The answers below come from the Zoom Phone skill of the Zoom plugin for Claude, a partner-built plugin in the anthropics/knowledge-work-plugins GitHub repository.

**Is the integration an account-level service using a server-to-server (S2S) pattern?** If so, `ZOOM_ACCOUNT_ID` is the relevant key. It is listed as optional, and its value is among the Server-to-Server OAuth app credentials in Zoom Marketplace.

**Does the Smart Embed iframe URL need to be overridden?** `ZOOM_PHONE_SMART_EMBED_URL` exists for that purpose and is optional. The Zoom Phone Smart Embed docs supply the URL, which is an `applications.zoom.us` path.

**Does a domain need to be approved for Smart Embed?** That change is made in the app's settings in Zoom Marketplace. Approved domains are not configured in the `.env` file.

**Have the app's OAuth scopes changed?** Then the app must be re-authorized. The plugin's note reads: "Re-authorize app after changing scopes."

**Where should OAuth secrets be stored?** The plugin's instruction is "Keep OAuth secrets server-side only."

Of these five cases, the first two are settled by adding an optional line to `.env`. The third takes place in Marketplace, the fourth is an authorization step, and the fifth is a rule about where secrets are kept.